**Q: I've got a pile of statements from my checking account, two credit cards and a brokerage account, and I'd love to have them in spreadsheet form. Is there something in the Claude marketplace for that?**

There is a plugin called Basic Money, listed at claude.com/marketplace/plugins/basic-money. Its listing describes it as "Bank, card and brokerage statements to spreadsheets, each one checked to add up." That covers all three kinds of account you mention: bank statements, card statements and brokerage statements are the inputs, and spreadsheets are the output. The listing also claims that each one is checked to add up, so by its own description Basic Money does a check on the numbers as well as the conversion.